**Where Cowork plugins fit best**

Cowork plugins, which package skills, connectors, slash commands, and sub-agents for Claude, are not limited to one field. According to Anthropic, they work for any use case. The company singles out one strength, though: it calls plugins especially powerful for tailoring Claude to specific job functions, and it names sales, legal, and financial analysis as examples.